Role-based access controls are an enterprise feature for Claude Cowork deployments that determines who gets what by group. Admins use them to create groups, assign custom roles, and scope which capabilities each team can use. The capabilities that can be scoped include Cowork, Code, web search and connectors, and Anthropic's list indicates there are more.